A rollout plan at an event ticketing vendor includes the line "rollback: disconnect the two Claude organizations." The plan also assumes that the internal tools manager, who administers only the employee side, will handle later changes in the portal.

Both assumptions fail for Enterprise Frontier Safeguards (EFS), which is in beta on Claude Platform. The vendor serves Claude to venues and is joining its internal organization, where staff use Claude, to the organization that carries customers' traffic. That link is permanent. It can't be undone whether the vendor creates a new internal organization or links one that already exists.

Control narrows as well: after linking, changes in the Verification Portal can be made only by someone who is an admin of all the linked organizations. The rollback line should be deleted, and portal duties assigned to such a person.